**Q: New admin here. Some of our laptops get Claude Code policy from both claude.ai and an MDM profile. Which setting controls what happens when there's more than one?**

The key is `managedSourcesBehavior`. When an organization delivers several managed settings sources to one machine, it tells Claude Code what to do with the others. It takes two values:

- `"first-wins"` is the default. Claude Code selects one source by rank and ignores those below it, apart from certain keys it reads from every admin source (remote settings, MDM or OS-level policy, and managed settings files).
- `"merge"` applies every admin source that delivers a policy key and combines them. It needs Claude Code v2.1.242 or later.

The ranking is identical for both values: remote settings, MDM or OS-level policy, managed settings files, then the HKCU registry.